**Input token cost of async tools**

Async tools on the Claude Messages API add some input tokens beyond the application's own tool output. The API inserts short text into running results (`status: "running"`) and into late results (further `tool_result` blocks for the same call), and that text is counted as input. Late results also get one or two added tokens for every line of the application's output. All of this text comes from the API, and the application doesn't write it or parse it.